Who issues the key for an Anthropic product analytics API depends on which API the key is for. Daily Claude Code metrics from the Claude Code Analytics API need a Console Admin API key, which an organization admin makes. Organization-wide data from the Claude Enterprise Analytics API needs the Analytics API switched on and an Analytics API key created, and both actions in claude.ai belong exclusively to the organization's primary owner.